**Working examples shipped with plugin-dev**

The plugin-dev plugin (Plugin Development Toolkit) for Claude Code ships working examples with its skills. The hook-development skill has 3 complete hook scripts: bash, write validation and context loading. For Model Context Protocol servers, mcp-integration has 3 configurations: stdio, SSE and HTTP. The plugin-structure skill offers 3 layouts (minimal, standard, advanced), and plugin-settings offers 3 examples (a read-settings hook, a create-settings command and templates). The command-development skill has 10 complete command examples, including review, test, deploy and docs.